**Checklist Items Compared with Named Errors in journal-entry-prep**

The `journal-entry-prep` skill in Anthropic's finance plugin gives reviewers two tools. One is a checklist of conditions to verify before approving a journal entry. The other is a list of 12 common errors. The checklist states what should be true, while the error list describes what goes wrong.

| The reviewer verifies that | Related error and its meaning |
|---|---|
| Debits equal credits. | An unbalanced entry has unequal debits and credits. The system should prevent it, but manual entries need checking. |
| Account codes exist and are appropriate for the transaction. | A wrong-account error posts to an incorrect general ledger account, especially one with a similar code. |
| The accounting period is correct and is not closed. | Wrong period is the matching error. |
| Auto-reversal is set appropriately. | A missing reversal is an accrual not set to auto-reverse, which causes double-counting. |

The checklist also asks that amounts be mathematically accurate and supported by calculations.

Some errors have no checklist line of their own. Wrong sign means a debit was entered as a credit or the reverse. Stale accruals are recurring accruals that were not updated when circumstances changed.

Beyond the six errors named above (unbalanced entries, wrong account, wrong period, missing reversal, wrong sign and stale accruals), the list holds six more. They are duplicate entries, round-number estimates, incorrect FX (foreign exchange) rates, missing intercompany elimination, capitalization errors and cut-off errors.

The skill does not provide financial advice, and entries should be reviewed by qualified financial professionals before posting.